**Q: We're on Enterprise. Am I right that nobody gets Opus 5.6 or Sonnet 5.6 in Claude Code until an admin enables them?**

Yes. In Claude Code 2.1.354, both models were off at first on Enterprise plans, and an admin can turn them on. After that, the `opus` and `sonnet` names and any saved 5.5 picks use the 5.6 models, while the default stayed on Opus 5.5 for the time being.

The Claude apps gateway has its own step. That release kept the gateway on the 5.5 models: its `auto_include_builtin_models` option leaves out Opus 5.6 and Sonnet 5.6, and both are refused until an admin lists them under `models`.